To learn what a company treats as a priority at board level, and which incumbents (vendors already in place) and which technology are attached to each such priority, a seller can ask an AI assistant connected to Draup's data. Draup's listing labels this category "Strategic priorities". It is one of the kinds of account intelligence offered by Draup for Sales, a plugin in the Claude marketplace.